Reply.io MCP for Claude is a Claude marketplace plugin that connects a Reply.io account to Claude. Besides tools for outreach sequences, its listing names tools for contacts, accounts, the inbox, tasks and mailboxes. They include the nine shown here, each of which begins with the same `reply_` prefix.

```
reply_add_account_note
reply_add_contact_note
reply_change_contact_owner
reply_blacklist_contact
reply_add_blacklist_domains
reply_change_inbox_category
reply_complete_task
reply_bulk_tag_email_accounts
reply_connect_email_account_warmup
```